What happened to a call, and which policy decided it, are both written on the event stream in Claude Managed Agents (beta). The first answer (`"allow"`, `"ask"`, or `"deny"`) is in `evaluated_permission`; the second is the `type` inside `evaluation`. Agent, MCP, and custom tool calls report them on `agent.tool_use`, `agent.mcp_tool_use`, and `agent.custom_tool_use` respectively, whatever the policy. On Amazon Bedrock, custom tool events omit `evaluated_permission` unless at least one of the agent's custom tools sets a `permission_policy`.